A real-estate site writes listing blurbs with the Claude API and wants a lower cost per request at the same quality. Its developer has been swapping models and trimming prompts in no particular order.

When reducing cost is itself the goal, and more than a spending ceiling on the tuning loop, the `/claude-api hillclimb` workflow narrows its eval loop to the cost objective. It searches the levers in this order:

1. Caching health.
2. A prompt audit.
3. A model × effort staircase walk across model choice and `effort`.
4. A prompt climb on the frozen model, meaning prompt edits with the model fixed.
5. A down-left re-probe.
6. A registered joint confirm.

The cost version also uses pre-registered adoption gates, criteria for accepting a change that are set in advance, along with cost-specific stopping rules. The developer therefore begins with caching and leaves model comparisons for the third stage.